**Pricing one million of each token type**

One million input tokens at $5 USD, one million output tokens at $25 USD and one million prompt cache read tokens at $0.50 USD add up to $30.50 USD. A team estimating how a move to Claude Fable 5.2 changes its spending can use those rates for the "before" side without adjusting for which of two models it runs today. The $0.50 cache read figure isn't universal across Claude models. These rates are the ones charged for Claude Opus 4.8 and for Claude Opus 5.